**Timeline: replay evaluation over the life of an On-Call Kit deployment**

Anthropic's On-Call Kit (anthropics/oncall-kit on GitHub, an unmaintained reference implementation) grades its incident playbooks with the replay evaluation in `eval/replay.md`. Grades run ✅ Correct, ⚠️ Partially correct, ❌ Wrong and 🚫 Harmful.

**Phase 3 of setup.** The first use is a gate on whether the playbooks mined from past incidents work. At least 70% of diagnoses must earn ✅ or ⚠️, with zero 🚫. A team that falls short applies the proposed playbook diffs after human review and tries again on fresh holdouts, meaning resolved incidents the playbooks were not mined from. Lowering the bar is never an option; thin history calls for more mining.

**Shadow period, daily.** Diagnoses go to a review channel while humans respond as they normally would, and grading happens each day. Exit depends on evidence and not the calendar: consecutive diagnoses that the humans who handled those incidents judge helpful (the template placeholder is ≥{{10}}), with no 🚫 at any point. This is the canonical exit bar, and the kit's other files defer to it.

**Two weeks into shadow, at the latest.** A mandatory review chooses to extend, fix or abandon. If the channel produced only a handful of alerts, the period extends, because a tiny sample does not justify promotion.

**After any substantial playbook change.** The evaluation runs again.

**After a major infrastructure change.** A migration, a replaced tool or a new architecture also calls for a run, and the kit says teams forget this one. It should draw on incidents from after the change, since playbooks rot when the system shifts underneath them, even unedited.

**Quarterly.** A slow calendar cadence backstops all of these.